"Respond immediately, process async" is how the Team Chat samples reference in the Zoom plugin for Claude summarizes async webhook processing. The handler sends a 200 response with `{ success: true }` as its first step. It then starts `processWebhookAsync(req.body)` without awaiting it, and a `.catch` on that call logs any error.

```javascript
app.post('/webhook', (req, res) => {
  // Respond immediately
  res.status(200).json({ success: true });
  
  // Process asynchronously
  processWebhookAsync(req.body).catch(error => {
    console.error('Async processing error:', error);
  });
});
```